**Q: My understanding is that the sweep in the healthcare contracts skill is an agent looping over each contract with tools. Is that so, and how do I test it?**

The sweep involves no agent loop. In the anthropics/healthcare contracts engine it is the script `sweep.mjs`, which runs one toolless extraction per document.

The contracts `verify` skill gives two checks. First, run it with `--limit 2` against a scratch database, set up by pointing the `CLAUDE_HEALTHCARE_DATA` environment variable at a scratch parent directory so that the live database stays untouched. Second, pass `--groups` with one family JSON covering two documents, and expect to see workers named `family:<label>` in `shard_coverage`.